**Q: I assumed the employment-legal plugin ships with a built-in table of salary thresholds and final-pay rules, so it works without any research tools. True?**

No. The skills in Anthropic's Employment Counsel Plugin (`employment-legal`, in the anthropics/claude-for-legal repository) intentionally do not store substantive legal rules. The README's examples include salary thresholds, restrictive-covenant enforceability, final-pay timing, release consideration periods and country-specific employment frameworks.

Instead, every jurisdiction-specific rule is researched and cited at the time of review. Legal research access is therefore a prerequisite, and the session needs the research tools you rely on. The README names web search, internal legal research integrations and team reference materials as examples.